**Q: I've been through our Claude admin settings looking for a switch to disable "sign in with Claude" for outside apps, or at least an allowlist. Where is it?**

There isn't one to find. Owners on Claude Team and Enterprise plans can't turn off signing in to other apps with Claude, which is in beta, and they can't limit which apps users sign in to. The exposure is narrow, though: an app gets an ID, when and how the user last logged in to Claude, and a name and email address if it asks, but no chats, projects, files, or memory. If your goal is to make users go through single sign-on (SSO) in a particular app, set that in the app's own admin settings.